Screenwriters using a script-feedback tool can either reply to Claude or click a pencil icon and reword something they typed earlier. The developer wants to know what each action costs in reprocessing, given that the tools, style guidance and reference scripts never change within a session.

The tool uses prompt caching in the Claude Messages API, with four `cache_control` breakpoints that each end a cached segment: tools, instructions, RAG documents (the reference scripts) and conversation. A plain reply appends a turn and leaves earlier content alone, so all four segments are reused. The pencil icon alters the conversation itself, so the first three segments are reused and the conversation segment is invalidated.

The pencil needs care on models with preserved thinking, where a request that edits earlier content can get a 400 error when it sends thinking blocks back. On those models, deliver the rewording as a new message.